If `already_registered` is still reported for Amazon S3 External Storage after you've confirmed Anthropic's setup file was deployed and called the Admin API's activate request again, move to a new bucket name. Do the same when no other Anthropic organization has used the AWS account. The new bucket needs a key and roles of its own, and you register it as customer-owned storage (Enterprise Frontier Safeguards, beta). An identical failure on the new bucket is something to tell your Anthropic account team.